# How to send text and then an image with the Python Agent SDK

Python applications send several messages to one Claude Agent SDK session through `ClaudeSDKClient`. Save a PNG as `diagram.png` in your working directory before running the code.

1. Open the client with `async with ClaudeSDKClient() as client:`.
2. Send text by passing a string to `client.query()`.
3. Read the answer with `async for message in client.receive_response():`.
4. Call `client.query()` again only once that loop has ended, so the next message gets its own response.
5. For an image, pass `client.query()` an async generator that yields user message dicts instead of a string.

```python
import asyncio
import base64
from pathlib import Path

from claude_agent_sdk import AssistantMessage, ClaudeSDKClient, ResultMessage, TextBlock


async def image_message():
    data = base64.b64encode(Path("diagram.png").read_bytes()).decode()
    yield {
        "type": "user",
        "message": {
            "role": "user",
            "content": [
                {"type": "text", "text": "What does this diagram show?"},
                {
                    "type": "image",
                    "source": {"type": "base64", "media_type": "image/png", "data": data},
                },
            ],
        },
    }


async def show(client):
    async for message in client.receive_response():
        if isinstance(message, AssistantMessage):
            for block in message.content:
                if isinstance(block, TextBlock):
                    print(block.text)
        elif isinstance(message, ResultMessage):
            print(f"Finished: {message.subtype}")


async def main():
    async with ClaudeSDKClient() as client:
        await client.query("Explain what a message queue does.")
        await show(client)
        await client.query(image_message())
        await show(client)


asyncio.run(main())
```

In the image message, `content` is a list with a text block and an image block. The image block's `source` has `type` set to `base64`, `media_type` set to `image/png`, and the encoded file in `data`.

The `show` helper picks Claude's text out of each `AssistantMessage` by looping over `message.content` for `TextBlock` items. A `ResultMessage` reports a `subtype`, such as `success`.